**Worked example: a first session with the SonarQube plugin**

A developer has just installed SonarSource's SonarQube plugin and wants Claude to refactor a module. The developer's organization uses SonarQube Cloud with Agentic Analysis enabled in its admin settings, which that feature requires.

*Setup.* The developer begins with the setup command:

```
/sonarqube:integrate
```

It leads through installing the CLI, authenticating, and wiring up the MCP Server (the plugin's Model Context Protocol server) and the hooks.

*The request.* The developer types a prompt describing the refactor. By SonarSource's account, the plugin automatically scans that prompt for 450+ secrets patterns before it reaches the LLM context window, which is the content the model receives.

*Reading files.* Claude opens the module's files. SonarSource says each file Claude reads goes through the same scan before its content enters the context window, the purpose being to keep secrets from leaking to the model.

*Editing.* Claude changes three files. Because Agentic Analysis is on, PostToolUse hooks, which run once a tool has been used, trigger SonarQube analysis after each edit, and the developer does not have to request it.

*Review.* Before opening a pull request, the developer stays in the terminal and uses the plugin's slash commands. They give on-demand access to five things: quality gate status (whether the code meets its required conditions), open issues, coverage, duplication metrics and dependency risks.